# Where to keep a `credential_process` program on an SSH host

A `credential_process` program named by the host's AWS profile is run by Claude Code outside the sandbox in Claude Desktop SSH remote sessions on Amazon Bedrock. The safest place for it is one that the user can't write to. At the least, keep it where no other user can change it, and outside the folder the session was opened in, every folder in `allowedWorkspaceFolders`, and the other places where the sandbox lets commands write.